`browser_state.state_changes` is where an application reports file downloads to the Claude API's browser use tool (`browser_toolset_20260801`). Each event rides on the result of the call that was running when it occurred. A download proceeds asynchronously and may stretch over several results, so three event types exist: `download_started`, `download_completed` and `download_failed`. The application chooses a `download_id` for each file and repeats it on later events so that they can be matched.